Earlier advice can stay in the message history even when a later Messages API request no longer offers the advisor. The Claude API accepts a request without its beta advisor tool, retains the historical `advisor_tool_result` blocks, and gives the model no way to consult the advisor on that request. Every advisor call must already have its result, with none pending. Thinking blocks in the history are an exception and can cause a 400 error. The request must also keep sending the header that covers the result blocks (not thinking blocks): `advisor-tool-2026-03-01`.